**Field by field: one authorization server entry**

With workload authorization grants, a self-hosted Claude Managed Agents server gets an agent's access token from an OAuth authorization server. The servers that it can ask are listed in `agent_identity.wag.authorization_servers`, which can be set only in the settings file. The table shows illustrative values for one entry.

| Field | Example value | Required |
| --- | --- | --- |
| `issuer` | `https://auth.example.com` | Yes |
| `urls` | `https://mcp.example.com/tickets` | Yes |
| `client_id` | `agents-server` | No |
| `allowed_step_up_scopes` | Not set | No |

`issuer` has to equal the issuer URL in the authorization server's metadata exactly.

`urls` holds the URL prefixes of the MCP servers that this authorization server protects. Matching compares whole path segments and requires the same scheme, host and port. Dropping the path from the example would cover every path on `https://mcp.example.com`.

`client_id` is for authorization servers that need a registered client. The entry has no client secret, since the agent identity signing key authenticates the client.

`allowed_step_up_scopes` has no default. It names values beyond the credential's scope that an MCP server can request by returning an `insufficient_scope` error. If the authorization server allows it, any MCP server under the entry can add those values to any agent's token, and no person approves the change.

The entry doesn't work alone. Grants also need the agent identity settings (`agent_identity.issuer` and exactly one of `key_file`, `key_secret` or `kms_key`) and entries in `mcp.allowed_hostnames`, here `mcp.example.com`. Removing `agent_identity.wag.authorization_servers` later affects existing credentials too: the server stops accepting new `wag` vault credentials, and calls under stored ones fail.